Whether a particular Claude model can use an uploaded file in a Messages request depends on the file's type. Every current Claude model handles images, while the PDF and code execution tool documentation lists which models handle PDFs and other file types. If the model supports the type, referencing the file by its Files API `file_id` works on that model.